An IT administrator keeps an inventory of every add-on her colleagues attach to Claude. A developer has asked to add one for investigating production logs, and she wants to record exactly which tools it makes available.

The add-on is the connector for Sazabi, an AI-native observability and security platform listed in the Claude marketplace. Its listing shows two tools, named `execute` and `search`. Those are the two entries for her inventory. The same listing describes what Claude can do through the connector as a whole: answer plain-English questions about logs, look up open issues and incidents with their root-cause analysis, pull production context into a coding session, and explore projects, dashboards and connected data sources.